When an organization webhook endpoint needs a new signing secret, a dedicated request handles it: `POST /v1/organizations/webhooks/{webhook_endpoint_id}/regenerate_signing_secret`. The result has its own type, `BetaOrganizationWebhookEndpointSigningSecret`, which differs from the `BetaOrganizationWebhookEndpoint` that `update` returns. Rust code using the Anthropic Rust SDK makes the request by passing `WebhookRegenerateSigningSecretParams` to the beta method `client.beta().organization().webhooks().regenerate_signing_secret`.

```rust
let webhooks = client.beta().organization().webhooks();
// params: WebhookRegenerateSigningSecretParams
webhooks.regenerate_signing_secret(params).await
```